**Does an Agent Skill that never gets used in a conversation cost anything?**

*I have a spreadsheet Skill installed, but most chats never touch spreadsheets.*

It costs only its metadata. At startup, the name and description of every Agent Skill are pre-loaded, whether or not the Skill turns out to matter, and nothing else from the Skill is loaded at that point. Claude reads the Skill's main file, `SKILL.md`, only when the Skill becomes relevant, and it reads any additional files only as needed.

In a chat where spreadsheets never come up, then, your Skill contributes its name and description while its instructions and extra files stay unread. This staged loading is why not every token in a Skill has an immediate cost.